An economics doctoral student, Priyanka, heard that Anthropic's data on AI use can now be explored by chatting with Claude. Her dissertation depends on running her own analysis, and she worried that the chat had replaced access to the data itself or put it behind a fee.

It has done neither. The full Anthropic Economic Index datasets stay freely available on Anthropic's website. The index measures how AI is actually being used in the economy, and the Anthropic Economic Index connector in claude.ai is an additional way to reach it, for people who want to ask plain-language questions without downloading a dataset or writing analysis code.

Priyanka can therefore get the full datasets from Anthropic's website for her own work, and use the connector when she wants to ask Claude something like which occupations use AI the most.